**Q: Our company runs a third-party deployment of Claude Desktop and IT switched off the Cowork tab. Doesn't that mean I can't group my chats into projects?**

No, Projects still works for you. Claude Desktop v1.25927.0 (2026-08-04) added Projects for organizing Chat conversations on third-party (3P) deployments, and Projects stays available even when an administrator has turned the Cowork tab off. You can create a project, start a new chat inside it, or move chats you already have into it. Moving existing chats means that conversations from before you created the project can be gathered in the same place as new ones.